As a member of the `model` object in `agent_with_overrides`, `inference_geo` fixes the geography that serves model requests for one Claude Managed Agents (beta) session. It works even if the agent's own model carries no geo pin. At the moment the session is created, the value is validated against `allowed_inference_geos`, a setting of the workspace. Leaving the field out of a `model` override has the opposite effect: any pin on the agent is cleared for that session.